**A dev server that can't open its port**

Chloe is a front-end developer on macOS. Her agent is supposed to start the app's development server and check a page, but since she confined its shell commands, the server can't listen on its port and the check can't connect to localhost.

The setting she needs is `allowLocalBinding`, part of `SandboxNetworkConfig` in the TypeScript Agent SDK. On macOS it allows processes such as dev servers to listen on ports and connect to localhost. The default is `false`, so she turns it on under `network` in the `sandbox` option of `query()`:

```typescript
options: {
  sandbox: {
    enabled: true,
    network: { allowLocalBinding: true }
  }
}
```

Like the other network settings, it applies to sandboxed Bash commands when `enabled` is `true` in the parent `SandboxSettings`.